**Needs approval versus Blocked for MCP App listings**

**Needs approval** is a tool permission in Claude that doesn't keep an MCP App off the Artifacts page. If the tool marked as a global entry point has this permission, Claude can still list its app. A global entry point is the mark that lets people open the app without asking Claude. **Blocked** behaves differently: a marked tool set to **Blocked** means the app isn't listed. Claude can ask the user for approval before the app's view opens.